An IT administrator at a logistics firm tracks internal software in a catalog, and each item has an ID. For the company's Claude Code plugins she keeps a separate spreadsheet that matches plugin names to catalog IDs, and it drifts out of date.

She can store the ID in the plugin itself. The manifest, `.claude-plugin/plugin.json`, has a `metadata` field, a free-form object for the author's own data such as catalog or entitlement fields:

```json
{
  "name": "deploy-tools",
  "metadata": { "catalogId": "cat-123" }
}
```

The keys inside the object are hers to choose. Claude Code doesn't read `metadata`, so a value there changes nothing about how the plugin loads or behaves. An entitlement field placed there has an effect only if her own tooling reads it and acts on it.